**I ran the tool Claude asked for. Do I return the output under some special "tool" role?**

In the Claude Messages API, the output travels in a message with the `user` role. That message's content is an array holding a `tool_result` block. Two fields do the work: `tool_use_id` repeats the `id` from Claude's `tool_use` block (the block in which Claude requested the call), and `content` holds what your tool produced.

Suppose Claude's request was:

```json
{"type": "tool_use", "id": "toolu_abc123", "name": "get_weather", "input": {"location": "Paris"}}
```

Your reply message is then:

```json
{"role": "user", "content": [
  {"type": "tool_result", "tool_use_id": "toolu_abc123", "content": "72°F and sunny"}
]}
```

Watch the field names: the call uses `id`, while the result uses `tool_use_id` with the same value, `toolu_abc123`.